**Switching model families without losing turn resumption support**

A team moving from `claude-opus-4-8` to a newer Opus can choose `claude-opus-5`, `claude-opus-5-5` or `claude-opus-5-6` and still resume turns with a token. Sonnet choices are `claude-sonnet-5`, `claude-sonnet-5-5` and `claude-sonnet-5-6`, and the Haiku choice is `claude-haiku-5-5`. Fable offers `claude-fable-5`, `claude-fable-5-1` and `claude-fable-5-2`, while Mythos offers `claude-mythos-5`, `claude-mythos-5-1` and `claude-mythos-5-2`. All of these, `claude-opus-4-8` included, are supported by Resumable Messages, which is in beta on Claude Platform.